Someone who wants to look for a hike or another outdoor adventure from inside Claude has a plugin in the Claude marketplace for that purpose. It lets users find their next outing directly in Claude by way of an outdoor exploration platform with curated trails. The plugin is named AllTrails, after that platform, and the marketplace lists it under the tagline "Find your next hike."